Use cases for Inference hooks, the Claude Enterprise feature that sends governed requests to an organization's AI security server for an allow or deny verdict, include these five:

- **Data loss prevention (DLP)**, the most common deployment.
- **Sensitivity label checks** on uploaded files, which rely on file checks (beta).
- **Real-time transcript archival**, where each transcript is saved as it arrives.
- **Prompt telemetry**, which measures how the organization uses Claude at the moment of use.
- **Policy engines** that enforce the organization's own rules before inference.